**Network access for Code tab shell commands on local-file Claude Desktop devices**

To allow no host for the Code tab's shell commands in Claude Desktop, where Claude Code's sandbox runs, an administrator can set an empty list of allowed hosts. Omitting the list is not the same thing. Starting with v4.16336.0, released 2026-11-03, omission no longer kept those commands offline on devices configured by a local file alone, including a file that a script copied, unless `blockReadsOutsideWorkingDirectories` is on. The behavior of Cowork and Chat stayed as it was. The list in question is the `coworkEgressAllowedHosts` key.